Opinion writing in grades 3–4 gives way to argument with evidence in grade 5, and in both cases the prompt depends on the text. One model prompt reads "Using evidence from paragraphs ___ and ___, explain how the author shows…". The lesson then ends with a single question, also text-dependent, which asks students to infer or to analyze craft. Those two final phases, the Writing Task and the Exit Ticket, come from the grades 3–5 ELA arc of Anthropic's `k12-lesson-plan-creation` skill.